A math homework helper has a "see how it reasoned" panel beside each answer. On Claude Fable 5 the answers arrive, but the panel has nothing readable to show.

The setting involved is `thinking.display`, which controls what thinking content the Claude API returns. On Claude Fable 5 and Claude Mythos 5 it defaults to `"omitted"`, the same default as Claude Opus 4.8, Claude Opus 4.7 and Claude Mythos Preview. To fill the panel with readable thinking summaries, set this inside the request's `thinking` object:

```json
"display": "summarized"
```

What comes back is a summary, so the panel should be labeled as one. Claude Fable 5 and Claude Mythos 5 never return the raw chain of thought. When a student asks a follow-up question on the same model, the app passes the earlier thinking blocks back unchanged, even if it reformats a copy for the panel.